Signups for a language-learning site jumped after an ad campaign, but the growth marketer suspects many newcomers never got anywhere. He needs to separate "people arrived" from "people got something out of it."

Anthropic's metrics-review skill, part of the product-management plugin in the knowledge-work-plugins repository, treats these as two separate L1 health categories. Acquisition asks whether new users are finding the product. It covers new signups or trial starts (volume and trend), signup conversion rate from visitors to signups, channel mix, and cost per acquisition for paid channels. Activation asks whether new users reach the value moment. It covers activation rate (the % of new users who complete the key action that predicts retention), time to activate from signup, setup completion rate for onboarding steps, and the first value moment. His campaign shows up in acquisition; his worry is answered by the activation figures.